A platform engineer at a travel-booking company manages Claude settings for several teams. He wants a record of Anthropic staff viewing the company's data, and he has two worries: whether his company qualifies, and whether a teammate could switch the record off with a stray click or a cleanup script.

The feature he wants is Access Transparency on Claude Platform, which reports human views of covered content as `anthropic_access` activities through the Compliance API. It is available to eligible customers. To learn whether his organization is one, he reads the contract terms or contacts the Anthropic account representative. His second worry has a direct answer: Access Transparency can't be turned off in the Claude Console or through the API. Neither a Console user nor a script calling the API can disable it.